**Admin API user management for Claude Enterprise**

The Admin API user-management endpoints for Claude Enterprise (claude.ai) organizations cover members, invites, groups, and custom roles. They left beta on August 19, 2026. Group and custom-role requests no longer require this header:

```
anthropic-beta: ce-user-management-2026-07-13
```

Requests that still send it are accepted unchanged, so existing scripts can keep the header in place.